**Our AI reviewer raises shaky findings, and the back-and-forth never seems to end. Does Anthropic's Claude Code webinar deal with that sort of thing?**

It was announced as doing so. Anthropic's webinar "How the Claude Code team does code review," set for November 18, 2026 and led by Claude Code PM Morgan Westlee Lunt, lists tuning AI code review among its topics. The tuning is done with two files, CLAUDE.md and REVIEW.md. Anthropic states two aims for it, and they match both of your complaints: findings should stay accurate, and review rounds should converge, meaning that the cycle of comments and revisions settles toward an end.